A new hire at an online retailer, Kwame, has signed in to Google Cloud again, and `/status` in Claude Code shows the correct project and workspace. Still, `Google Cloud authentication failed` keeps coming back. His team uses Claude Models on Google Cloud (Anthropic managed), the Anthropic-run Claude API reached through a Google Cloud project.

Two checks are left, and both concern the project named in the `GCP project` line of `/status`. The first is the IAM role, the Google Cloud permission grant. The Google account or service account that runs Claude Code needs `roles/claude.user` or `roles/claude.admin` on that project, and either one is enough for this check. The second is the service: `claude.googleapis.com` must be enabled on the same project.

The role can be granted with the service's grant command, and the service enabled through its account setup steps. Kwame can also ask a project admin to do either one.